# Picking an Opus, Sonnet or Haiku model for an approval-gated agent

An approval-gated agent is one whose tool calls pause until a person approves them. In Claude Managed Agents, that behavior comes from the `always_ask` permission policy. The `auto` policy is no substitute, since the server can let a call run under it without asking anyone. Permission policies are in beta under the `managed-agents-2026-04-01` header.

The Python SDK call takes a `name`, a `model` and a `tools` list. Setting the policy in the `default_config` of `agent_toolset_20260401` gates every tool in that toolset:

```python
agent = client.beta.agents.create(
    name="Gated Reviewer",
    model="claude-sonnet-5-6",
    tools=[
        {
            "type": "agent_toolset_20260401",
            "default_config": {"permission_policy": {"type": "always_ask"}},
        },
    ],
)
```

The example uses `claude-sonnet-5-6`. The other Sonnet models that support permission policies are `claude-sonnet-5-5`, `claude-sonnet-5` and `claude-sonnet-4-6`.

Opus offers the longest list, with seven supported IDs. The 5-series entries are `claude-opus-5-6`, `claude-opus-5-5` and `claude-opus-5`. The 4-series entries are `claude-opus-4-8`, `claude-opus-4-7`, `claude-opus-4-6` and the dated `claude-opus-4-5-20251101`.

Haiku has two supported IDs: `claude-haiku-5-5` and the dated `claude-haiku-4-5-20251001`. Several Fable and Mythos models are supported as well.

The feature is available on the Claude API, Claude Platform on AWS, Claude Models on Google Cloud (Anthropic managed), and Amazon Bedrock, where some behavior works differently.